The travel-planning assistant that Kwame built on the Claude API looked solid during his own trials. Two days after launch, complaints arrived: travellers were pasting in whole email threads, mixing languages and asking about things he had never pictured.

This is a familiar outcome. Once a prompt is deployed to production, users interact with it in ways the developer never anticipated, and a prompt that seemed sound under limited testing can quickly break down against the full variety of real-world inputs.

Prompt evaluation addresses the gap by measuring a prompt's effectiveness through automated testing. Kwame can run his prompt through an evaluation pipeline, which yields objective metrics across a broader range of test cases, and then revise the prompt according to those scores. The aim is to find such failures during development, before travellers do.